**What has to persist for a scheduled review to resume**

A scheduled review agent can pick up its earlier findings only if its state outlives each run, so it needs a persistent host. For the Claude Cookbook's repository reviewer (`scheduled_review.py`, built on the Python Claude Agent SDK, published August 26, 2026), that state is two files. First comes the transcript of the session, written by the SDK under `~/.claude/projects/`, or under `projects/` inside `CLAUDE_CONFIG_DIR` if you set that variable. Second comes a file stored next to the script in the directory it runs from, named `.last_review_session`.